**Decision guide: does Fakechat fit the job?**

The Fakechat plugin for Claude Code is a web chat that runs on localhost, meaning on the developer's own computer. Four questions help to settle whether it suits a task.

1. **Is the goal to test the channel notification flow?** If so, the plugin matches its stated purpose. Fakechat is described in its marketplace listing as a test surface, a place to try out behavior, and the channel notification flow is what it is meant to test. A goal other than testing falls outside that description.

2. **Does the test go beyond sending plain messages?** The chat supports file upload, and it supports edits. A test that includes either action can be carried out in Fakechat.

3. **Should the test avoid tokens and outside services?** Fakechat needs neither. It uses no tokens, and no third-party service is involved in the chat.

4. **Must the chat limit who can use it?** Here the plugin does not fit. Access control, the ability to decide who is permitted and who is not, is absent from Fakechat, and its listing says so plainly with the words "no access control."

A yes to the first three questions points toward Fakechat. A yes to the fourth describes a requirement that the plugin does not meet.